Notes and action items that people and agents can both act on are what a meeting becomes in monday, the AI workspace. The product's Claude Marketplace listing says this applies to every meeting and files it under turning meetings into action. The feature responsible for producing those notes and action items is named AI Notetaker.